Dozens of workloads at a customer-support software company get tokens from one identity provider: the billing service, nightly report jobs, staging experiments. To save time, an engineer proposes a matching rule loose enough to cover them all.

The rule in question belongs to the company's OAuth app for Linked billing, the beta Claude API feature in which customers pay through their own Claude organization. On the app's **Client authentication** tab in the Claude Console, a **Subject pattern** (matched against a token's `sub` claim) or claim conditions under **Advanced match options** decide which tokens count.

Anthropic's authorization server, `auth.claude.com`, accepts any token from the provider that matches these settings. A loose pattern would take in the report jobs and staging workloads too. The settings should be as narrow as the back end allows.